**Which Microsoft 365 actions count as sends in Claude Desktop**

Sending a new email (`outlook_send_mail`), sending a draft (`outlook_send_draft`) and forwarding mail (`outlook_forward_mail`) share special approval rules with creating and updating calendar events (`outlook_create_event`, `outlook_update_event`). Posting in a Teams chat (`teams_send_chat_message`), posting in a channel (`teams_send_channel_message`) and replying in a channel (`teams_reply_channel_message`) follow the same rules. Together these eight are the send tools of the local Microsoft 365 connector in Claude Desktop.